`/maker-setup`, the onboarding command of the cwc-makers plugin in anthropics/claude-plugins-official, includes a PowerShell line for Windows machines where `git` is not available. It fetches the moremas/build-with-claude repo as follows:

```
curl.exe -L -o bwc.zip https://github.com/moremas/build-with-claude/archive/refs/heads/main.zip; tar -xf bwc.zip; Rename-Item build-with-claude-main build-with-claude
```

Three commands run in sequence. `curl.exe` saves `main.zip` under the name `bwc.zip`, `tar -xf` extracts it, and `Rename-Item` changes `build-with-claude-main` to `build-with-claude`.